**Q: Lead age in lead-triage: newest scores highest?**

Not in the urgency dimension. The lead-triage skill in Anthropic's Small Business plugin reads a HubSpot lead's age from `createdate` and gives the most age points to leads that are 7–21 days old. Those get +10, because the skill treats that span as the prime follow-up window. A lead under 7 days old gets +5, which is half as much. Leads older than 60 days lose points, at −5. These age points sit inside the urgency dimension, which is scored from 0 to 25 and also includes a signal for urgent keywords in notes.